`row.usage.total_tokens` holds the token total on each row that the Anthropic Python SDK returns from `client.beta.organization.analytics.usage.list`, the beta-namespace method for the Claude Platform Usage and Cost Analytics API. The result can go straight into a `for` loop. With `group_by=["workspace_id"]`, `row.group.workspace_id` identifies the workspace, and `row.starting_at` gives the row's start time.

```python
import anthropic

client = anthropic.Anthropic()

rows = client.beta.organization.analytics.usage.list(
    starting_at="2026-09-01T00:00:00Z",
    ending_at="2026-09-08T00:00:00Z",
    time_bucket_width="1d",
    workspace_ids=["wrkspc_01JwQvzr7rXLA5AGx3HKfFUJ"],
    group_by=["workspace_id"],
)

for row in rows:
    print(f"{row.starting_at} {row.group.workspace_id}: {row.usage.total_tokens}")
```